**Q: As I understand it, the inbox-manager digest closes by asking just one thing, with only two choices. Correct?**

Correct. The last part of the email digest from the inbox-manager skill, in Anthropic's Small Business plugin, is called the approval prompt. The skill's digest format reference defines it as "One question, two ways to answer. Not three." The business owner can either send all of the drafted replies or review them one at a time.

In the reference's fictional worked example, where 11 drafts are waiting, the prompt reads:

```
Send all 11 drafts, or review them one at a time?
```

The skill tells Claude to send nothing until the owner has answered that question.